Five options are available for saying what kind of work a pull request to anthropics/claude-quickstarts contains. The contributor can mark it as a bug fix, a new feature, a documentation update or code refactoring, or can choose the last option and supply a description:

```markdown
- [ ] Other (please describe):
```

In the repository's `.github/pull_request_template.md` file, this checklist sits under the heading Type of Change.